**Questions and answers on surprising HubSpot CRM API results**

The answers draw on the endpoint reference in the hubspot-api skill, part of the hubspot plugin in Anthropic's claude-tag-plugins repository.

*Why does a contact come back without `phone` or `jobtitle`?*
HubSpot returns only default properties when `properties=` is missing. For a contact those are `email`, `firstname`, `lastname`, `hs_object_id`, `createdate` and `lastmodifieddate`. A company yields `name`, `domain`, `hs_object_id`, `createdate` and `hs_lastmodifieddate`. The modified-date name differs between the two, with the `hs_` prefix on companies. The reference's advice is to pass `properties=` explicitly every time in real usage.

*Why did an `IN` filter find nothing and report no error?*
For string properties, the entries in `values: [...]` must be lowercase. The rule covers `NOT_IN` too, and values that break it silently match nothing.

*Why did `CONTAINS_TOKEN` miss part of a word?*
That operator matches whole words. A `*` wildcard can be used as a prefix or suffix.

*Which other search filter operators exist?*
The list includes `NOT_CONTAINS_TOKEN`, `HAS_PROPERTY`, `NOT_HAS_PROPERTY`, the equality pair `EQ` and `NEQ`, and the ordering operators `LT`, `LTE`, `GT` and `GTE`. `BETWEEN` takes both a `value` and a `highValue`. Date values may be ISO-8601 or epoch milliseconds.

*Why is a deleted record in the recycle bin?*
`DELETE /crm/v3/objects/{type}/{id}` archives a record rather than erasing it, and this soft delete lasts about 90 days in the recycle bin. Permanent removal is a different call, `POST /crm/v3/objects/{type}/gdpr-delete`, whose body is `{objectId}` or `{idProperty, objectId}`. That GDPR delete cannot be reversed.